**Update Service Account Workspace Member works on explicit memberships only**

The Claude API's Update Service Account Workspace Member endpoint changes a service account's role only where the workspace membership is explicit. A service account's membership in the default workspace can be implicit, and that implicit membership cannot be updated with this endpoint. To set a role on it, add the service account to the workspace explicitly with a different call:

```
POST /workspaces/{workspace_id}/service_accounts
```